A site reliability engineer's company uses AI only to write code. After a long night tracing an outage, she asks whether anyone applies it to the later stages too, such as watching live systems and finding out why something broke.

Ramp does, according to its episode of Office Hours with Boris Cherny on claude.com. The company runs agents across its entire engineering lifecycle: writing code, reviewing it, monitoring production, and root-causing incidents, which means tracing them to their underlying cause. Boris Cherny's guests are Ramp Chief Technology Officer Rahul Sengottuvelu and Staff Software Engineer Austin Ray. Their conversation covers Claude Code setups, loops versus dynamic workflows, and building with future models in mind. The last two lifecycle stages are the ones she was asking about.